**Making something happen every time in Claude Code**

A requirement that must be met on every occasion is not guaranteed by writing it into standing instructions. In Claude Code, both the project file CLAUDE.md and an output style, which shapes how Claude responds, are followed as instructions. They combine with each other, but enforcement comes from neither. The feature meant for every-time behavior is the hook, an action that Claude Code runs at a lifecycle event.